A studio making an interactive-fiction app for visionOS 27 has seen Swift samples that only ever name Opus and Sonnet. Its lead wonders whether Claude's Fable and Mythos models are off limits when going through Apple's framework.

They are within the supported set. Claude for Foundation Models, the beta Swift package that provides Claude to Apple's Foundation Models framework on the OS 27 betas, supports three Fable models and four Mythos models:

- **Fable:** `claude-fable-5-2`, `claude-fable-5-1`, `claude-fable-5`
- **Mythos:** `claude-mythos-5-2`, `claude-mythos-5-1`, `claude-mythos-5`, `claude-mythos-preview`

To select one, the team passes a `ClaudeModel` value as the `name:` argument of `ClaudeLanguageModel`. They can look at `ClaudeModel` in Xcode for the constants in their package release. If an ID they want isn't compiled in, they construct a `ClaudeModel` for it and state its capabilities explicitly.